A controller preparing for a board meeting needs an overview of company spending, information on the firm's credit line, and a check on which rules apply to one employee. He would like to know whether the Navan plugin for Claude reaches those topics.

Its marketplace listing includes admin tools named for all three. For spending and funding, it lists:

```
expense___admin_summarizeSpend
expense___admin_listSpendAnalysisOptions
expense___admin_listCreditLineFundInformation
```

For users and policy, it lists:

```
expense___admin_readUser
expense___admin_readUsers
expense___admin_readUserPolicy
```

By name, `summarizeSpend` and `listSpendAnalysisOptions` fit the overview, `listCreditLineFundInformation` fits the credit line question, and `readUserPolicy` fits the employee check. There are separate singular and plural user tools, `readUser` and `readUsers`. All six names begin with `expense___admin_`.